Twelve days and eighteen days receive different labels in one sample triage: the 12-day-old lead is described as in its "prime window," while the 18-day-old lead is called "approaching stale." The age of a lead, in other words, is read as a cue about timing. Both labels are attached to sample leads in the happy-path example that accompanies the lead-triage skill of Anthropic's Small Business plugin.